Between `settings.yaml` and `/settings.yaml` as a file's destination in a Claude Managed Agents (beta) sandbox, the second is the one to use. Destinations should start with `/`, and that includes nested ones such as `/config/settings.yaml`. The rule concerns the `mount_path` of a file resource, which should be absolute, as in these Python entries:

```python
resources = [
    {"type": "file", "file_id": "file_abc123", "mount_path": "/settings.yaml"},
    {"type": "file", "file_id": "file_def456", "mount_path": "/config/settings.yaml"},
]
```

Both resolve under `/mnt/session/uploads/`.